**Worked Example: Two Pull Requests and the Code Review Plugin**

This example is hypothetical, and its scores are invented for illustration. It follows a developer using Code Review, a Claude marketplace plugin for automated pull request review, with the default settings.

The developer's first pull request is still a draft. The plugin passes over it, because drafts are among the four kinds it skips automatically, along with closed, automated and already-reviewed pull requests.

The second pull request is open, written by hand, and not yet reviewed. On its branch the developer runs `/code-review`, which launches the full review: analysis of the changes, scoring of potential issues, and feedback posted straight to GitHub.

Five independent agents look at the changes. Suppose each returns one finding, rated on the plugin's 0-100 confidence scale and compared with the default threshold of 80:

| Reviewer | Score | Posted? |
|---|---|---|
| Bug detection | 92 | Yes |
| CLAUDE.md compliance checking | 85 | Yes |
| Git history context analysis | 70 | No |
| Code comment verification | 55 | No |
| Previous PR comment review | 30 | No |

Two findings clear the threshold and become comments. The remaining three fall short and are withheld. The plugin's marketplace listing credits this rule with dramatically cutting false positives and review noise.

On GitHub, the developer opens the comment about the bug. It includes a direct link containing the full SHA hash and a range of line numbers, and that link leads to the precise lines in question.